**Agent Skills and domain expertise**

Agent Skills give AI agents domain expertise. A skill, which is a folder containing a `SKILL.md` file, captures specialized knowledge in the form of reusable instructions and resources. The range of knowledge is wide: a legal review process, a data analysis pipeline and a way of formatting presentations are all examples of what the open Agent Skills format can hold.